**The name of the results method in the C# SDK**

Autocomplete is offering no help to a contractor who is finishing a pet-adoption site. He sent Claude a group of animal bios in one submission, the job has finished, and he keeps typing the obvious word for fetching the output without finding a method by that exact name.

He is working with the Message Batches API, which handles many requests as one batch. In the Anthropic C# SDK there is no `Results` method on `client.Messages.Batches`. The method that reads a batch's results is `ResultsStreaming`, and it takes the batch ID:

```csharp
await foreach (var item in client.Messages.Batches.ResultsStreaming(batch.ID))
{
    Console.WriteLine(item.CustomID);
}
```

`client` is an `AnthropicClient`, and `batch` is a batch whose `ProcessingStatus` has reached `"ended"`. He should also expect the bios in any order, and match each to its animal by `CustomID`, the label he set on the request.